Amazon Bedrock, Claude Platform on AWS, and Microsoft Foundry (hosted on Azure) all omit the same pair of models from their support for the compaction with preserved thinking beta, which covers valid thinking in turns kept after a summary the API wrote. The pair appears only for Microsoft Foundry (hosted on Anthropic), Claude Models on Google Cloud (Google managed), and the Claude API. These two models are Claude Mythos 5.1 and Claude Mythos 5.2.